A Claude Code mod that needs to add a `$` noun or withhold one cannot do it with a `*`, namespace or negated hook, because those forms were reduced to observing in Claude Code 2.1.323 (November 12, 2026). Validation tightened in that release as well: `claude plugin validate` began failing mods whose hook departs from the single accepted form, although installed mods continued to load. The requirement is to hook the event by its name, `engine.create`.